**Q: Every earnings update drafted with the earnings-reviewer plugin has to end with an appendix of models, quotes and peer data, correct?**

Not so. The report template of the plugin's earnings-analysis skill, in Anthropic's financial-services repository, marks the appendix on pages 11-12 as optional, and each of its three parts has its own qualifier.

Detailed quarterly models go in if space allows, with income statement detail, cash flow highlights and balance sheet highlights. Call transcript highlights are optional and consist of key Q&A excerpts and notable management quotes. A peer comparison appears if peers have reported, covering how the results compare to competitors and the market share implications.

The appendix embeds the final charts: Chart 11, a peer comparison, and Chart 12, additional supporting charts.